It works on her laptop and not on the fresh build machine: a Ruby app that drafts seating announcements for a community theater cannot get a Microsoft sign-in token for its Claude calls. The Gemfile is identical on both. The laptop has the Azure CLI installed, and the build machine does not.

That gap matters for Ruby with Claude in Microsoft Foundry. The SDK itself takes one command:

```bash
bundle add anthropic
```

For Microsoft Entra ID authentication, the app passes the client a token provider, the piece that supplies tokens. The provider Anthropic documents for Ruby gets its tokens from the Azure CLI, so using that provider requires the Azure CLI to be installed. Although the CLI is an optional prerequisite for Foundry in general, her choice of provider makes it necessary, and she adds it to the build machine.